`inferenceIdpAuthFlow` is an enum key in the managed configuration of Claude Desktop on 3P, named "Identity provider sign-in flow" in the app and available since version 2.7032.0. It sets how the identity-provider sign-in runs and accepts two values. `browser`, the default, runs the sign-in in the system browser. `broker` runs it through the operating system's Microsoft Entra broker. For `browser`, the administrator registers the redirect URI `http://127.0.0.1:<port>/callback` with the identity provider. With Entra, the URI to register has no port: `http://127.0.0.1/callback`.